**The OpenTelemetry Collector in production Claude SDK tracing**

The OpenTelemetry Collector is a vendor-neutral proxy that batches, retries, redacts and fans spans out to one or more backends. For production export of Claude SDK spans, place one between your services and the observability vendor so that application code never holds vendor credentials. Pair it with `BatchSpanProcessor` instead of `SimpleSpanProcessor`. On exit, shut down the tracer provider so the final batch is flushed. Claude SDK tracing is in beta.

```python
# Python, on exit; provider is your registered OTel provider
provider.shutdown()
```